The end-to-end evaluation in the Claude Cookbook guide "Retrieval augmented generation" (published July 2, 2024) grades a RAG pipeline's final answers with a judge model. For each question, the judge compares the Generated Answer, which the pipeline produced, with the Correct Answer, which serves as the reference. It replies in XML with its reasoning followed by a verdict of `true` or `false`:

```xml
<content>
<explanation>...</explanation>
<is_correct>true</is_correct>
</content>
```

In the recorded run, Claude 3 Haiku generated the answers and Claude 3.5 Sonnet acted as the judge.